Marcus freelances as a frontend developer. A client has asked him to restyle a sample agent chat project, beginning with the list of conversations down the left edge and then the area where people type and read replies. He needs to know which file draws what.

The project is the Simple Chat App demo in anthropics/claude-agent-sdk-demos, and its React frontend is in the `client/` directory. `App.tsx` is the main app component. The left sidebar with the chat list is `components/ChatList.tsx`, and the main chat interface is `components/ChatWindow.tsx`. The WebSocket hook is `hooks/useWebSocket.ts`.

His sidebar work belongs in `ChatList.tsx` and his conversation-area work in `ChatWindow.tsx`. The same directory also holds `index.tsx` as the entry point, `index.html` as the HTML template and `globals.css` for Tailwind CSS.